**How do I hand each on-demand runner its startup secret in Kubernetes without leaving Secrets behind?**

*These are self-hosted Claude Code runners behind the Agent Proxy (public beta), started by a `spawn-runner` hook.*

Make the runner's Job own the Secret, so Kubernetes deletes both together. In the hook, work in this order:

1. Create the runner's Job.
2. Generate the Secret's manifest with `kubectl create secret generic`, `--from-file=environment-secret=<file>`, and `--dry-run=client -o json`.
3. Add the Job to the manifest's `ownerReferences`.
4. Pipe the result to `kubectl -n claude-runners create -f -`.

The owner has to be set before the Secret is created, which is why you edit the dry-run output first. The file to copy is the one in `CLAUDE_RUNNER_WORK_ORDER_FILE`. The orchestrator deletes it when your hook exits, so finish the copy before then.